An operator who wants to adjust how a Claude Enterprise MCP tunnel deployment behaves works with proxy settings and chart values. Anthropic's reference groups these two under the topic Configuration. They apply to the tunnel stack, which runs on each pod or host that acts as a tunnel client. One proxy behavior that can be changed is the set of allowed address ranges: by default the proxy connects only to the RFC 1918 private ranges, and another range can be allowed.